**Is there a cap on how many sessions can run tools at once in the Docker Compose version of self-hosted Claude Managed Agents? I'm planning a demo with 12 in parallel.**

Yes, the cap is 10. The Compose stack starts 10 workers, the processes that run sessions in sandbox containers, and a worker looks after a single session's container at a time. If your first 10 demo sessions each hold a worker, the tool calls of sessions 11 and 12 wait until a worker is free to take them. To count the sandbox containers that are currently up, run:

```bash
docker ps --filter label=cma-server.sandbox
```

Bear in mind that the Compose stack is meant for development. For production, Anthropic recommends the release's two Helm charts on Kubernetes.